A print shop wants a live activity panel listing each action its quoting agent takes, including calls to the shop's own paper-stock function, with enough detail to decide whether to execute them.

Claude Managed Agents puts tool calls on the session's event stream under three types: `agent.tool_use`, `agent.mcp_tool_use` and `agent.custom_tool_use`. All three carry an `evaluated_permission` field. A custom tool call also supplies `event.name` and `event.input`, and its `evaluated_permission` decides whether the client runs the tool. In TypeScript:

```typescript
case "agent.custom_tool_use":
  console.log(event.name, JSON.stringify(event.input));
  if (event.evaluated_permission === "allow") {
    await client.beta.sessions.events.send(session.id, {
      events: [{
        type: "user.custom_tool_result",
        custom_tool_use_id: event.id,
        content: [{ type: "text", text: await callTool(event.name, event.input) }],
      }],
    });
  }
  break;
```

The developer writes `callTool`. This snippet covers only `"allow"`. A value of `"ask"` means the call is paused: the client first sends `user.tool_confirmation`, and runs the tool only if it was approved.